**When to skip compaction**

Compaction is the Claude API's context-management primitive that replaces a long conversation with a summary. It is lossy, meaning specific details get summarized away. Skip compaction if an agent's sessions stay well under the context window, because it adds lossiness you don't need and gives up fidelity for headroom the agent won't use. The Claude Cookbook lists this among its workload recommendations, which are hypotheses to test on your own agent.